**I keep a list of target companies and want to hear when they raise money or start hiring. I think the Deepline plugin has something for this, maybe with Slack updates. Is that right?**

Yes. The skill you want is account-signals, part of the Deepline plugin in the Claude marketplace. It tracks account signals across a watchlist of companies, which matches the list you already keep. The listing says to use it for hiring trends, funding rounds, company news and industry trends, and it also names a daily Slack digest as one of its uses. Funding and hiring are both covered, and the digest gives you a once-a-day summary in Slack.